# Questions and answers: what happens in an Agent tool call in the Claude Agent SDK

The Agent tool is how Claude starts a subagent, a separate agent instance that handles a focused subtask.

**My application defines no agents. Can Claude still delegate?**
Yes. A call to the Agent tool that names no `subagent_type` gets the built-in `general-purpose` subagent. To remove that default, set `CLAUDE_AGENT_SDK_DISABLE_BUILTIN_AGENTS=1`, after which such a call fails with `subagent_type is required`.

**The tool result says `status: "async_launched"` and holds no report. Is something broken?**
No. Background execution is the default for a subagent that the main agent spawns, and the report arrives in a later turn. When Claude's next action needs the report, the call blocks instead and returns `status: "completed"`.

**Does the subagent see the conversation so far?**
Only if it is a fork, a subagent that inherits the parent conversation. For any other subagent, the Agent tool's prompt string has to carry the file paths, error messages or decisions that the task depends on.

**Which model does the subagent run on?**
That depends on the `model` field of its `AgentDefinition`:

- An alias such as `'fable'`, `'opus'`, `'sonnet'` or `'haiku'`, or a full model ID, overrides the model for that agent.
- `'inherit'` reuses the model of the agent that spawned it.
- Without a `model` value, Claude Code picks one in the subagent model order.

To require the spawning agent's model, state it explicitly, as in this Python definition:

```python
from claude_agent_sdk import AgentDefinition

summarizer = AgentDefinition(
    description="Summarizes findings.",
    prompt="You write short summaries.",
    model="inherit",
)
```